# Side by Side: ZDR and HIPAA Status in Claude Managed Agents

Two data handling programs are listed for Claude Managed Agents, a beta feature, and for its webhooks, the notifications that report major events such as a session terminating. One program is zero data retention, abbreviated ZDR, and the other is HIPAA. The headline status is the same under each, while the details differ.

| | Zero data retention | HIPAA |
| --- | --- | --- |
| Status | Not eligible | Not eligible |
| Exception | Self-hosted Managed Agents under Legacy ZDR | None listed |

**Reading the ZDR column.** Zero data retention cannot be obtained for Managed Agents or for its webhooks. One case stands apart: self-hosted Managed Agents under Legacy ZDR. Both parts of that description matter, since the exception names a deployment that is self-hosted and that falls under Legacy ZDR.

**Reading the HIPAA column.** Here the status reaches all Managed Agents sub-features. Webhooks are one of them, so they are not HIPAA eligible. The self-hosted exception is stated for ZDR alone and has no counterpart in this column.

**Where the terms apply.** Three Claude API endpoints are named as applicable:

- `/v1/agents`
- `/v1/sessions`
- `/v1/environments`

Each of the three is covered by the terms in the table: no HIPAA eligibility, and no ZDR eligibility outside self-hosted Managed Agents under Legacy ZDR.